Python's standard `logging` module is where the Claude Python SDK records tool failures in the beta tool runner. Whenever a tool raises an unhandled exception, the SDK logs the full exception with its stack trace. No other SDK logs a failed tool. Outside Python, catch the exception inside the tool function and log it there before returning or rethrowing it.